Two findings of the same vulnerability category can receive different ratings in different repos, and in Claude Security (beta, Enterprise plans) that outcome is expected. SQL injection behind a login, for example, is High when it lets an attacker read and change data, but Medium when it exposes only a few non-sensitive fields. Claude judges each finding by its exploitability in your own codebase, drawing on the project's threat model. The resulting value, one of Critical, High, Medium, or Low, is the finding's severity.